# Worked example: tagging a Claude project with the Anthropic TypeScript SDK

An administrator wants to add a new value to a project tag key and then change the tags on one Claude project. The beta namespace `client.beta.organization.apps` has three resources for the job: `projectTagKeys` for the keys, `projectTagKeys.values` for the values under a key, and `projects.tags` for the tags on a project. In the code, each `...Params` variable is a stand-in for that call's parameters.

```ts
const apps = client.beta.organization.apps;

// Keys
const keys = await apps.projectTagKeys.list({ ...keyListParams });
const key = await apps.projectTagKeys.retrieve(projectTagKeyID, { ...keyParams });

// Values of one key
const values = await apps.projectTagKeys.values.list(projectTagKeyID, { ...valueListParams });
const value = await apps.projectTagKeys.values.create(projectTagKeyID, { ...valueParams });

// Tags on one project
const before = await apps.projects.tags.retrieve(claudeProjectID, { ...tagParams });
const after = await apps.projects.tags.update(claudeProjectID, { ...tagUpdateParams });
```

The first call is GET /v1/organizations/apps/project_tag_keys, so `keys` is a `BetaProjectTagKeysPageCursor`. The second appends the key's ID, as GET /v1/organizations/apps/project_tag_keys/{project_tag_key_id}, and `key` is a `BetaProjectTagKey`. Both methods that `projectTagKeys` itself offers are reads.

Values can be written as well as read. The two value calls share /v1/organizations/apps/project_tag_keys/{project_tag_key_id}/values. A GET there produces `values`, a `BetaProjectTagValuesPageCursor`, and a POST produces `value`, a `BetaProjectTagValue`.

The final pair switches identifiers from the tag key ID to the Claude project ID. Both calls target /v1/organizations/apps/projects/{claude_project_id}/tags, with GET for `retrieve` and POST for `update`. Since each returns `BetaProjectTags`, `before` and `after` have the same type.